A dashboard that Mei built for her research group always shows exactly twenty dreams, even though she knows the workspace holds far more. Her first attempt at a fix was asking for 500 at once.

Twenty is the default page size of the Claude API's beta List Dreams endpoint, `GET /v1/dreams`. The `limit` query parameter controls the maximum number of dreams in one response, and it accepts values from 1 to 100, so 500 is out of range. The largest single request Mei can make looks like this:

```bash
curl "https://api.anthropic.com/v1/dreams?limit=100" \
    -H 'anthropic-version: 2026-10-21' \
    -H 'anthropic-beta: dreaming-2026-04-21' \
    -H "Authorization: Bearer $ANTHROPIC_API_KEY"
```

Beyond one hundred, she follows the `next_page` cursor by passing it as `page`.